Two readers run in a sheet-music annotation app written in Python: one follows the whole conversation, and one follows a helper agent that suggests fingerings. The developer needs each to stop reading when its own work is finished.

Claude Managed Agents (beta, header `managed-agents-2026-04-01`) signals this with a different event for each loop. A preview loop on the session-level stream breaks on `session.status_idle`. A loop on a session thread stream, which follows one thread of a multiagent session, breaks on `session.thread_status_idle`. That event is emitted when the thread's turn completes and the thread goes idle.

```python
# Session-level stream
for event in stream:
    match event.type:
        case "session.status_idle":
            break

# Session thread stream
for event in stream:
    match event.type:
        case "session.thread_status_idle":
            break
```

When the session reader is copied to make the helper's reader, this exit case changes along with the call that opens the stream.